"No manual bullets" is one of the rules that the ppt-template-creator skill, from Anthropic's anthropics/financial-services repository, sets for the PowerPoint template skills it generates. Those skills should use python-pptx's `paragraph.level` to create hierarchy instead of typing bullet characters, because the slide master handles the formatting. In the skill's pattern, `tf` is a placeholder's text frame, and level 1 makes a bullet:

```python
p = tf.add_paragraph()
p.text = text
p.level = level
```